Three earlier server versions are candidates for a rollback at a company that makes greenhouse-monitoring software. Its operator is sorting them by one question: does this version have per-agent tokens or not?

For self-hosted Claude Managed Agents, that question is too coarse. Workload authorization grants, the beta feature that gets an OAuth access token for each agent, are configured under `agent_identity.wag`, and releases differ in what that setting accepts. If `client_id` is set there and the target release lacks `client_id` under that setting, the server can't start. One setting can therefore block a rollback target.

The operator should ask two things of each candidate. First, is it 0.17 or earlier? Those releases lack grants and can't start with `agent_identity.wag` set at all. Second, does it have `client_id` under `agent_identity.wag`? If it doesn't, `client_id` must not be set when that release starts.